OffDeal, an AI-native investment bank, ran each of its workstreams on a separate, dedicated agentic workflow before it adopted the Claude Agent SDK. One workflow built seller lists, another built buyer lists, another created confidential investment memorandums, and so on. CEO and founder Ori Eldarov said each API call was smart, but because the team had to define the best way to solve a problem in advance, "if we came across a problem outside the predefined instructions, the models did very poorly." A change to a standard operating procedure also broke the matching workflow.